To spot incomplete messages in exported Claude chats, Fatima searches the text for a bracketed ellipsis and highlights every hit. Her check misses some gaps and flags a message in which the user had typed the symbol themselves.

She is reading remote session transcripts from the Compliance API. For some products, a session comes back as the messages of the user's chat, and in such a `user` message a paragraph that is exactly `[…]` can stand for words left out. The mark is unreliable in both directions: not every omission has one, and a user can type one.

The field to read is `truncated` on the `text` block. On these sessions it is true when part of the message is left out, so Fatima should base her highlighting on it and drop the text search.